**Encryption keys** is the area of the Claude Console's Data retention page where a Claude Platform organization adds customer-managed encryption keys (CMEK), such as a Google Cloud KMS key. Its address is `https://platform.claude.com/data-controls/retention#encryption-keys`. When the page opens without it, choose **Organization** in the dropdown menu at the top.